**Offering a private server's tools to Claude from Python**

To make the tools on a private Model Context Protocol (MCP) server available to `claude-opus-5-6` through a research-preview MCP tunnel on Claude Platform, declare the server under its tunnel URL, then refer to it by the same name in an `mcp_toolset` tool entry. The Messages API request carries the MCP connector beta `mcp-client-2025-11-20` and goes through the Python SDK method `client.beta.messages.create`.

```python
client = anthropic.Anthropic()

response = client.beta.messages.create(
    model="claude-opus-5-6",
    max_tokens=1000,
    betas=["mcp-client-2025-11-20"],
    mcp_servers=[
        {
            "type": "url",
            "url": "https://echo.YOUR_TUNNEL_DOMAIN_HERE/mcp",
            "name": "echo",
        }
    ],
    tools=[{"type": "mcp_toolset", "mcp_server_name": "echo"}],
    messages=[{"role": "user", "content": "Use the hello tool to greet tunnel."}],
)
```